`name` is the frontmatter field in `SKILL.md` that identifies an Agent Skill, and it accepts three kinds of character only: lowercase letters, numbers and hyphens. A value like `testing-code` fits. Character set is not the only constraint, because `anthropic` and `claude` are reserved words that the field cannot contain. That rules out `anthropic-helper` and `claude-tools`, even though both are written entirely in lowercase letters and hyphens.